**Q: So NavigateAI resolves incidents faster with Claude Tag, correct?**

Yes, according to Anthropic's "The Claude Tag guide for startups" (November 13, 2026), which reported that NavigateAI's mean time to resolve issues had improved with Claude. In one case, Claude had the root cause eight minutes after a Sentry alert fired, and the fix was merged 93 minutes after the alert. Mike Chen, NavigateAI's head of engineering, said: "Fast-moving startups typically have to pick speed over structure. Claude Tag gives us both. It's a brain that connects the dots across all our tools, so we get the structure without having to build it ourselves."